**Where do admins manage the combined chat and Cowork mode in Claude Desktop?**

There are two controls for unified Claude, the mode that joins chat and Claude Cowork in one message box. One is the Unified Claude switch in the Enterprise Admin Console. The other is the `desktopHome` setting, which an admin delivers through MDM or through a bootstrap server. These controls matter for organizations using Amazon Bedrock, Google Cloud, or Microsoft Foundry, because unified Claude is on by default there in current versions of Claude Desktop, and leaving `desktopHome` unset reads as `standard`, which turns it on.